After updating Claude Code, Kwame, a site reliability engineer, notices that one panel on his observability dashboard has gone blank. It used to show the arguments passed to each tool call, drawn from the OpenTelemetry events that Claude Code emits.

The cause is a change in Claude Code 2.1.85. Since that release, `tool_parameters` in OpenTelemetry tool_result events are gated behind an environment variable, and they are included only when it is set:

```
OTEL_LOG_TOOL_DETAILS=1
```

Without that setting, tool_result events do not carry `tool_parameters`, which explains the empty panel. To get the data back, Kwame sets `OTEL_LOG_TOOL_DETAILS=1` in the environment where Claude Code runs, and the tool_result events then include the parameters again.